**Postmortem: a six-month usage backfill that had to be rewritten**

A team wanted half a year of token history from Claude Platform's Usage and Cost Analytics API (beta), using curl against `GET /v1/organizations/analytics/usage`. Their first script got five things wrong.

1. **One request for the whole period.** A single request spans at most 31 days, or 24 hours with `1m` buckets. The script now loops over shorter windows. Each `starting_at` is required, falls on or after 2026-01-01 and lies within the last 456 days.
2. **The beta header only on the first call.** curl needs `anthropic-beta: analytics-usage-cost-2026-08-24` on every request, follow-up pages included, plus `--globoff` because names such as `group_by[]` contain brackets. The SDKs and the `ant` CLI send the header and fetch later pages themselves (PHP through `pagingEachItem()`, Ruby through `auto_paging_each`).
3. **Retrying a dead cursor.** The script paged correctly, repeating identical parameters with `page=<next_page>` while `has_more` was true. It then received HTTP 410 and resent the same cursor. A 410 means that a data refresh expired the cursor, so the window restarts from its first page. An SDK iterator can hit the same 410.
4. **Window edges at arbitrary times.** The API rounds both ends down to a UTC bucket boundary, or to the hour when no bucket width is given. The team compared a `1d` read with an unbucketed read, and the two covered different spans. Both ends now sit at UTC midnight, which neither read moves.
5. **A final window ending "now".** Data usually lands within 4 hours but can take up to 24. The last `ending_at` is now no later than a `data_refreshed_at` value seen in an earlier response, since that field marks where complete data ends.

Finance also asked to treat the backfill as final. Closed months can still be revised, so billed amounts come from the invoice.